Claude analyzes a Messages thread for key details when it reads one through the "Read and Send iMessages" extension of Claude for Desktop on a Mac. It looks for things such as guests' dietary needs or the type of event, and those details shape both its research and the note it saves. In a potluck thread, Claude might pick up that one guest needs gluten-free food and add a gluten-free mini-recipe to the note.